Four front-office seats, three middle-office seats and three back-office seats make ten functions, and for each one Anthropic lists what Claude takes on and what stays with the team. Trading and execution, portfolio management and deals, quantitative research, and research and diligence are the front four. Operations, compliance and legal, and risk management sit in the middle. Investor relations, fund finance and treasury, and engineering, data, and security form the back office. This map is the new operating model in Anthropic's guide "The AI investment firm".